A team that wants to give Claude a large library of Agent Skills (packaged instructions and resources) may worry about filling the context. The worry is unfounded: many Skills can be installed without a context penalty. Each Skill that has not been triggered contributes only its name and its description. Those two values come from the YAML frontmatter, are loaded at startup into the system prompt, and are always present. This always-loaded tier is called Level 1, or metadata.